**Extending an export tool so that it can also delete**

A Claude Enterprise tool that already exports claude.ai chats through the Compliance API holds `read:compliance_user_data`, and that scope alone gives it no power to delete. Adding a cleanup step through Delete chat, Delete file, Delete project document, or Delete project calls for a further permission, since all four endpoints demand it and their effects cannot be undone. That permission is chosen on its own when the Compliance Access Key is created, and it is named `delete:compliance_user_data`.